`CLAUDE_CODE_PROCESS_WRAPPER`, the variable that makes Claude Code start its own processes through a corporate launcher, covers two more kinds of process in Claude Code v2.1.210 or later. The first is the session processes that Remote Control starts. The second is the split-pane teammate sessions that agent teams open in tmux or iTerm2. Teammate panes are interactive rather than background processes, yet the launcher applies to them because Claude Code starts them from its own binary. The variable has no effect on Windows.